Content-strategy, a skill in Anthropic's Small Business plugin, is meant to be used in four situations: when a small business owner asks what to post, wants a content plan, asks what's selling, or asks what to promote this month. It produces a 30-day content brief. Before that brief feeds into the `social-content-engine` skill, which handles asset generation, content-strategy has Claude get the owner's approval.